**How obvious is the hidden reference in a canvas-design piece supposed to be? Should everyone who sees it get it?**

Not everyone needs to. In Anthropic's canvas-design skill, the reference drawn from the user's request must be refined enough to deepen the work without announcing itself. A viewer who knows the subject should feel it intuitively, and other viewers should simply experience a masterful abstract composition. The skill labels this very important and gives Claude a musical comparison: "Think like a jazz musician quoting another song - only those who know will catch it, but everyone appreciates the music."